`/math-proof:siege` is the command that starts the siege skill of the math-proof plugin in Claude Code, a skill that works on one hard mathematics problem in rounds. Its usage line is:

```
/math-proof:siege [NAME=value settings] <the problem, stated in full, or the path of a file holding it>
```

Optional settings come first, then the problem. The skill's argument hint adds `DIR=run-directory`, which names the directory used for the run.